A real-estate listing writer validates token responses strictly. It rejects the first one because the permission returned differs from the one requested, and it crashes on renewals because an ID field is gone.

Neither is a fault in Claude Platform OAuth (beta). For a `billing:attribution` connection, which bills a customer's Claude organization, both the `authorization_code` grant and the `refresh_token` grant return four fields:

- `access_token` holds the connection's access token.
- `token_type` is `Bearer`.
- `expires_in` gives seconds until expiry, at most `3600`.
- `scope` is always `workspace:inference`, not the scope the app asked for.

The `connection_id`, for example `ocon_01HV9Z`, comes back only from the `authorization_code` grant, so the app should store it at the code exchange. The field `refresh_token_expires_in` gives the seconds until the refresh token expires and is absent when there is no `refresh_token`. The parser should treat both fields as optional.